Pre-fetched passages can't be attached as search results to what a user says to an agent in Claude's Managed Agents. Consider a recipe assistant whose backend has already looked up three recipes and formatted them as `search_result` blocks, the content type for text with a source and title. Those blocks reach the session only when they arrive in a tool result. The event type that won't accept them is `user.message`.